Priya leads a backend team that asks Claude for bug fixes in a Slack channel. She worries that the resulting pull requests will show up under one engineer's name, so reviewers would question the wrong person about code that engineer never wrote.

Claude Tag handles this by giving Claude its own GitHub identity, the Claude GitHub App. A pull request that Claude opens from a channel or a DM is authored by Claude rather than by a person. To put this in place, someone who is both an owner of the GitHub organization and an Owner in the Claude organization links GitHub at **Organization settings > Git providers**. The team's repositories are then granted to the channel in Claude Tag admin settings.